Rashid writes software for a museum's visitor help desk. Partway through an agent conversation, he wants to work with a system message that carries an updated gallery notice, and he wonders whether it could include a floor plan image.

It cannot. In the Claude Managed Agents beta Sessions API, the content block in a mid-conversation system message is `BetaManagedAgentsSystemContentBlock`, and it is text-only. The block has two fields: `type`, which is `"text"`, and `text`, a string holding the content with a minimum length of 1. An empty string does not meet that minimum.

```json
{
  "type": "text",
  "text": "The east gallery closes early today."
}
```

Rashid writes the notice, including any directions from the floor plan, as plain text.